**Q: A while ago I saved some `env` variables in the Enterprise Admin Console's Claude Code settings. Can I ignore them when we update Claude Desktop?**

No, check them first. For third-party (3P) deployments, Claude Desktop v20.24353.0 (2027-01-05) made Code sessions follow the variables under `env` in those settings that turn features off or set timeouts and size limits. Variables that were already saved started to apply with that update, so an old timeout or a switch that disables a feature can take effect once devices have the version.

Remote setups differ: over SSH and in WSL, few of these variables apply.